The user profile ID sent with a Claude API request, a `uprof_` value naming one end customer, leads to these outcomes when it is absent, wrong or changed:

| Case | Result |
| --- | --- |
| No ID | The request isn't attributed to any end customer |
| Malformed or unrecognized ID | Rejected with a `400` |
| Mid-conversation switch to or from a `passthrough` ID | Earlier thinking blocks can be lost |

A `passthrough` profile is one for a company that buys API access from you.